**Q: Has Anthropic ever fixed one of its own skills because of evals? I'd like a concrete case before I invest time in them.**

Its PDF skill is the case Anthropic gave when it announced eval support in skill-creator on March 3, 2026. The skill had previously struggled with non-fillable forms. On those forms, Claude had to place text at exact coordinates with no defined fields to guide it. According to Anthropic, evals, which are tests that check Claude does what you expect for a given prompt, isolated the failure. Anthropic then shipped a fix that anchors positioning to extracted text coordinates.